Lena, a developer, runs research work in a managed-agent session, and the result has to be a slide deck. Nobody has a presentation program open in that session, so there is no live document to edit.

The Market Researcher plugin, listed in the Claude marketplace, includes `pptx-author` for this case. Rather than driving a live PowerPoint document, the component produces a .pptx file on disk. The listing calls this "headless", meaning the deck is written as a file without a live PowerPoint document being operated. It says the component is meant for managed-agent sessions with no open Office app. Lena's setup meets that condition, so `pptx-author` is the part of Market Researcher that fits, and the output she should look for is the .pptx file.